"Spread vs cluster" is a construction pattern in the math-olympiad skill (math-olympiad plugin, anthropics/claude-plugins-official). It applies to optimization problems over permutations or configurations, and it claims that the symmetric choice, such as the identity, the diagonal or regular spacing, is often the worst case, not the best. According to the pattern, the intuition "symmetric = optimal" breaks down when the objective rewards large substructures that symmetry prevents from forming.